To act on an Android app, an AI agent needs a way to reach the app's UI elements. Android Debug Bridge (ADB) and the Android Accessibility API are the two routes used for this by Android-MCP, an open-source MCP server in the Claude marketplace. Its listing gives this way of interacting with the interface the name "Native Android Integration" and counts it as a key feature.